# The Claude Opus line on Amazon Bedrock, newest to oldest

Eight Claude Opus models are listed for Amazon Bedrock's `bedrock-runtime` endpoint. A request names one by inference profile ID, which joins a routing prefix (`global`, `us`, `eu`, `jp` or `au`) to the base model ID with a period. Prefix coverage does not rise steadily with the version number.

Claude Opus 5.6, base ID `anthropic.claude-opus-5-6`, takes two prefixes, `global` and `us`. Its predecessor Claude Opus 5.5, `anthropic.claude-opus-5-5`, takes all five. The Sonnet line shows the same split: Claude Sonnet 5.6 (`anthropic.claude-sonnet-5-6`) has `global` and `us` only, and Claude Sonnet 5.5 (`anthropic.claude-sonnet-5-5`) has the full set.

One step further back, Claude Opus 5 (`anthropic.claude-opus-5`) has four prefixes, with `jp` missing. Claude Opus 4.8 (`anthropic.claude-opus-4-8`) and Claude Opus 4.7 (`anthropic.claude-opus-4-7`) both have five. Claude Opus 4.6 matches Opus 5 with `global`, `us`, `eu` and `au`, and its base ID ends in a suffix that is easy to forget: `anthropic.claude-opus-4-6-v1`.

The two oldest entries are deprecated. Claude Opus 4.5, `anthropic.claude-opus-4-5-20251101-v1:0`, takes `global`, `us` and `eu`. Claude Opus 4.1, `anthropic.claude-opus-4-1-20250805-v1:0`, takes `us` alone, with no `global` option. The only other deprecated model in the list is Claude Sonnet 4.5 (`anthropic.claude-sonnet-4-5-20250929-v1:0`), which takes all five prefixes.

Retirement dates for these models on Bedrock come from Amazon Bedrock's model lifecycle page. Bedrock is partner-operated, so the partner sets lifecycle dates, and they can differ from the Claude API schedule.

Models numbered 4.6 or lower also don't support API version `2026-10-21` on Bedrock. The latest Anthropic SDK sends that version by default, and such requests can return a 400 error.